**How far can one scroll call travel in browser use?**

Ten scroll-wheel notches is the most a single positional scroll may request in Claude's browser use tool (`browser_toolset_20260801`), one is the least, and three applies when no amount is given. That count is `scroll_amount`, an optional input of the `scroll` member, which acts at a viewport coordinate and moves `"up"`, `"down"`, `"left"` or `"right"` according to `scroll_direction`. Your application checks the range, as the API won't. Reaching an element that already has a reference involves no notches or direction: `scroll_to` brings it into view.